**Sandboxes that quit moments after starting**

A mobile screenshot-testing service uses Claude Managed Agents (beta), self-hosted. Its Python loop takes each claimed work item, starts a sandbox for it and continues to the next one. The workers inside those sandboxes finish with their sessions almost immediately.

The cause is a default in `work.poller()`, the helper that polls the work queue. Its `auto_stop` option (TypeScript: `autoStop`; Go: `AutoStop`) defaults to `True` (`true` outside Python), so the poller posts a stop signal for each item once the loop body finishes with it. Here the body finishes right after the launch, and a worker finishes with a session when its work item is stopped.

Set `auto_stop` to `False` (TypeScript: `false`; Go: `param.NewOpt(false)`). The worker in the sandbox must then post the stop when the session's work ends, as `ant beta:worker run` and `handle_item()` do.